The Claude API skill came bundled with Claude Code and was also published at https://github.com/anthropics/skills/tree/main/skills/claude-api. Anthropic released it on April 29, 2026 as an open-source Agent Skill. Its job was to give Claude up-to-date reference material, across eight languages, for building on the Messages API and on Claude Managed Agents.